Logs for a camera-rental assistant are easy to search because the developer generates a fresh UUID for each call and pastes it above the equipment catalog in the prompt. The side effect is that the catalog never gets reused, even on back-to-back requests.

Values like this are the most volatile class of input for prompt caching on the Claude API. Timestamps, UUIDs and random IDs differ on every request, and since caching is a prefix match on exact bytes, such a value invalidates everything positioned after it.

Two fixes are available. The first is to eliminate the value: the UUID can live in the application's own logs and never enter the prompt. The second, if Claude really needs to see it, is to move it to the very end of the prompt, past the last `cache_control` breakpoint, so that the catalog ahead of it stays identical.